A grid with three fixed columns (requests, input, output) displays Claude ceilings in a market-research firm's ops console, and one row renders blank with no model names. That row is probably the batch entry. The Rate Limits API endpoint `/v1/organizations/rate_limits`, which needs Admin API credentials, returns groups whose limiters differ by type. In Anthropic's example response, entries of type `model_group` list `requests_per_minute`, `input_tokens_per_minute` and `output_tokens_per_minute`. The group for the Message Batches API has no model list and a single, different limiter:

```json
{
  "group": { "type": "batch", "id": "rlg_01Wn3pBz6kCg9vHtQ7mLxD5a" },
  "models": null,
  "limits": [{ "type": "enqueued_batch_requests", "value": 500000 }]
}
```

The 500000 is an example figure. Rendering each `{type, value}` pair from `limits` as it arrives, and labeling the row by `group.type` when `models` is `null`, fills the blank row.